The Human Resources plugin for Claude, a people operations plugin in the Claude marketplace, lists performance reviews among its uses. Under the heading Performance Review, its listing gives this example prompt: "Draft a performance review summary based on this quarter's goals and feedback." The request names one output, a draft summary of a review, and two inputs to base it on, the goals for the quarter and the feedback.